**Q: We've got a `403`-style worry before we even start: which organizations are eligible for Anthropic's Plugins API? I assumed any account with an API key would do.**

An API key alone isn't enough, because eligibility depends on the type of organization. The Plugins API, which inventories and manages plugins through endpoints under `/v1/organizations/plugins` and `/v1/organizations/plugin_marketplaces`, is offered to Claude Enterprise organizations only.

Two cases are explicitly excluded. A Claude Platform organization (the kind managed in Claude Console) has no access, and neither does an organization with HIPAA readiness enabled. Before writing integration code, confirm that the organization is on a Claude Enterprise plan and that HIPAA readiness is not turned on for it.